The bug or chore that keeps getting put off because it is boring, not because it is hard, makes an ideal starting point for a new user. Such work meets both recommended criteria when it is a real task and limited in scope. When a teammate wonders where to begin with Claude Code, the advice in Anthropic's Claude Code champion kit is to pick a task of this kind.